Claude connects to the legal technology stack through three building blocks, according to Anthropic's guide "Claude for the legal industry." MCP (Model Context Protocol) connectors bring matter data into Claude. Practice-area plugins bundle the workflows that lawyers run most often. An open-source ecosystem lets in-house teams and firms extend Claude to match how they practice. The stack in question includes contract lifecycle systems, research platforms, document management, e-discovery and data rooms.